A real-estate assistant keeps notes about each agency between conversations. Its developer runs several sessions on one machine with a common disk and wonders who keeps one session away from another's files.

In Claude Managed Agents (beta) self-hosted sandboxes, responsibility for memory stores is split. The store itself stays hosted by Anthropic, with version history. The Python, TypeScript or Go `EnvironmentWorker` downloads a working copy to `/mnt/memory/<store-name>/` and syncs it on an interval.

That working copy under `/mnt/memory/` is the operator's for as long as the session lasts. Permissions and isolation between sessions sharing a filesystem are therefore the developer's job to set up on that disk.

Memory stores are unavailable to self-hosted sessions on Claude Platform on AWS and on Claude Models on Google Cloud (Anthropic managed), and the `ant` CLI worker does not mount them.